**IT says it is installed, so what now?**

A new paralegal gets a one-line note saying Claude has been added to everyone's Outlook. She wonders whether she has to download something or wait for further setup.

After an admin deploys Claude for Outlook, the add-in that brings Claude into the inbox and calendar, the remaining steps for a team member are short. She opens Outlook, opens any email, selects the Claude button, and signs in with her Claude credentials. The add-in is generally available on Pro, Max, Team, and Enterprise plans, and not on the Free plan.

The button's place depends on the client. In Outlook on the web and new Outlook on Windows, she selects Apps on the message's action bar or More apps on the ribbon, then Claude. If desktop Outlook does not show the button, she restarts Outlook.